After trying a context-window forecast for a single session, a mobile developer decides she wants it installed instead of passing a flag each time she starts Claude Code. Token Weather supports that through the local marketplace in the `claude-code/mods` folder of the anthropics/claude-code-playground repository. Working from that folder in her clone, she runs two commands:

```bash
claude plugin marketplace add ./
claude plugin install token-weather@claude-code-playground-mods --scope user
```

The first command adds the current folder as a local plugin marketplace. The second installs Token Weather from it, naming the marketplace `claude-code-playground-mods` and setting the scope with `--scope user`. The repository's other mods can be installed from the same marketplace. All of them need Claude Code 2.1.287 or later, where mods load by default.